**What gets pulled out of the calculator's JSON output in the clinical-trial-protocol skill?**

If the sample size script succeeds, the clinical-trial-protocol skill in Anthropic's anthropics/healthcare repository has Claude read `waypoints/02_sample_size_calculation.json`, the file the calculator writes. Five things are extracted from it. The first is the endpoint type. Next come the sample size per arm (`n_per_arm`) and the total sample size (`n_total`). Claude also takes every input assumption: `effect_size` and `std_dev` for a continuous endpoint or `p1`/`p2` for a binary one, together with `alpha`, `power` and `dropout`. The last item is the adjusted sample size that accounts for dropout. The extracted results then serve as input when Claude writes protocol Sections 8-11.